**How to ask again when the condensed history never came**

A veterinary clinic's booking agent has `tools` for calendars and stock. It uses message threads with threshold compaction on the Claude API (beta headers `message-threads-2026-08-12` and `compact-2026-01-12`). At the token trigger, a response arrives whose `compaction` block has `content: null`, so there is no summary. The developer wants a simple retry.

A retry is the same request sent again; for a continue request, `previous_message_id` stays unchanged. The API then makes another summary call.

Success isn't guaranteed. The call might fail again, for example because the request has `tools`, as this one does. After `stop_reason` `"refusal"`, it might be refused again, and two alternatives are preferred: writing your own summary, which is allowed only while no async tool call is running, or sending the full conversation without `thread`.